**`--mcp-config` in Claude Code Action v1.0**

`--mcp-config` is the Claude Code CLI flag that adds custom MCP servers to Claude Code Action v1.0. It is written inside the `claude_args` input and replaces the v0.x `mcp_config` input. The flag accepts the configuration as inline JSON:

```yaml
- uses: anthropics/claude-code-action@v1
  with:
    claude_args: |
      --mcp-config '{"mcpServers": {"custom-server": {"command": "npx", "args": ["-y", "@example/server"]}}}'
```

It also accepts a path to a file that holds the configuration, as in `--mcp-config /path/to/mcp-config.json`.